**"We're on Foundry" isn't a full answer**

A contractor is adding uninterrupted recaps to a theater company's stage-management assistant, whose rehearsal chats run for weeks. The brief says only that it is deployed on Microsoft Foundry. For background compaction, the Messages API beta (header `compact-2026-09-04`) that summarizes history while the conversation carries on, the contractor must first ask who hosts, because Foundry has two model lists.

Hosted on Anthropic, it lists 17 models, the same set as Claude Models on Google Cloud (Google managed), including Fable and Mythos versions. Hosted on Azure, it lists seven: Claude Opus 5.5, Opus 5, Opus 4.8, Sonnet 5.6, Sonnet 5.5, Sonnet 5 and Haiku 5.5. All seven also appear on the Anthropic-hosted list, so any of them covers both cases. A model such as Claude Opus 5.6 is listed only for the Anthropic hosting.